A department headquarters has bought AI access for several bureaus beneath it. The administrator at the top wants to decide how much each bureau receives, but she has no wish to add and remove every bureau's employees herself.

Claude for Government splits those two jobs. Department-level administrators can allocate seats and prepaid usage to sub-agencies while allowing each sub-agency to manage its own users. In her case, she divides the seats and the prepaid usage among the bureaus, and each bureau handles its own roster. Anthropic presented this in its July 7, 2026 announcement as "Administration that matches how departments are organized." It is one of the governance capabilities that came with the public beta of Claude Code and Claude Cowork in Claude for Government Desktop, which let administrators allocate and control spending across departments.